While building an admin dashboard, a front-end developer named Sofia wants a colored badge beside each person invited to her company's Anthropic organization. She has sketched badges for "sent", "opened" and "declined" and needs to check them against the real data.

Those labels do not match. In the Claude API, the `BetaOrganizationInvite` object, which the beta Create Invite endpoint (`POST /v1/organizations/invites`) returns, has a `status` field with exactly four possible values: `"pending"`, `"accepted"`, `"expired"` and `"deleted"`. Her component needs one badge per value, keyed on those lowercase strings. A response fragment looks like this:

```json
{"email": "user@example.com", "status": "pending", "type": "invite"}
```